**On my computer I open Claude's cloud browser with the side panel icon. What's the equivalent on my phone?**

On iPhone and Android, go to the cloud browser's card in your chat or task and either tap the card itself or tap "Open." From there you can select "Take control" and complete your step, keeping in mind that Claude can see what you enter.

The button for returning control has a shorter label on phones: "Hand back," where web and desktop show "Hand back to Claude." If you signed in to a site and don't want Claude acting as you, sign out before tapping it. The cloud browser, hosted on Anthropic's servers, is in beta on Pro, Max, and Ultra plans.